A budget analyst at an agency copied her chats from Claude for Government Web, the web app, into Claude Desktop. She opens last month's spending discussion, types a follow-up question, and gets a dialog where she expected an answer.

Nothing is broken. The first time you send a message in an imported conversation, Claude Desktop connected to Claude for Government shows a **Resume imported session?** prompt. Click **Trust and resume**, and the conversation continues.

The confirmation is per conversation, so the analyst sees it once in the spending chat and once more in each other imported chat she picks up. It applies to both kinds of import: the web app import, and the zip file import that moves Claude Desktop data from another computer.